An accepted Model Context Protocol (MCP) deprecation SEP (Specification Enhancement Proposal) leads its author to edit the draft specification in the SEP's pull request; the sponsor verifies the edits before setting `final`. The author adds a `@deprecated` JSDoc tag in `schema.ts` referencing the SEP and the revision in which the deprecation takes effect, a prose notice with the same information, an entry under "Deprecated" in that revision's `changelog.mdx`, and a listing in the deprecated registry.